**Q: What are the quote, metric and search tools in the CoinMarketCap plugin for Claude called?**

Going by their names, seven tools in the Claude marketplace listing for the CoinMarketCap plugin fit that description. For quotes and information on cryptocurrencies, the list has `get_crypto_quotes_latest`, `get_crypto_info` and `get_crypto_metrics`. Two tools have "global" in their names: `get_global_metrics_latest` and `get_global_crypto_derivatives_metrics`. The remaining two are the search tools, `search_cryptos` and `search_crypto_info`. These seven are only part of the plugin's tool list, which also includes entries such as `get_crypto_latest_news` and `daily_market_overview`.